When Claude answers too many messages in a Slack group DM that weren't addressed to it, ask it to wait for mentions. A top-level message like `@Claude only reply here when someone mentions you.` brings up a card in the thread offering **Confirm** and **Cancel**. There are 30 minutes to press **Confirm**, and only a non-guest with a connected Claude account in your organization can do so. All participants are affected. This is how Claude Tag is switched to mention-only replies.